Three teams at a bike-share operator own three assistants: billing in C#, the station dashboard in PHP and fleet rebalancing in Rust. Each has a job that takes minutes, and each team wants Claude to pause cleanly once it runs out of other work.

Async tools on the Claude Messages API cover this. A slow call gets a `tool_result` with `status: "running"` first and its outcome later, and `tools` must include the wait tool. These three SDKs declare it through a `WaitTool20261101` type.

C#, as an entry of a `List<ToolUnion>`:

```csharp
new WaitTool20261101 { MaxWaitSeconds = 600 }
```

PHP, with the class `Anthropic\Messages\WaitTool20261101`:

```php
WaitTool20261101::with(maxWaitSeconds: 600)
```

Rust:

```rust
.add_tool(WaitTool20261101::new().max_wait_seconds(600))
```

The 600 is the longest single wait in seconds. Each application answers the wait call itself and enforces that limit, because the API keeps no connection open during a wait.